An organization that wants Claude Desktop on 3P to authenticate people through its own OpenID Connect identity provider, and to present each user's token as the Bearer credential to its gateway, proxy, or server, has one duty on the receiving side: validate the token's audience (`aud`), since without that validation any token from the tenant gets accepted. On the desktop side, the administrator sets `inferenceCredentialKind` to `external-idp` and describes the provider in an object key that arrived in version 2.7032.0. The app labels that key "Identity provider (OIDC)", and its configuration name is `inferenceIdpOidc`.